**Q: Common Room plugin, weekly-brief command: which skill does it rely on?**

It relies on weekly-prep-brief. The weekly-brief command, in the partner-built Common Room plugin in Anthropic's knowledge-work-plugins repository, tells Claude to follow that skill to build the briefing. The instruction is one line in `commands/weekly-brief.md`:

```
Follow the weekly-prep-brief skill:
```

Four numbered steps come after that line. Claude is to retrieve external meetings from the calendar, ask the user for their calls if no calendar connector is available, research the accounts and attendees, and compile one weekly briefing. The two names differ slightly: weekly-brief is the command, and weekly-prep-brief is the skill that the command points Claude to.